Remote session endpoints, the read-only Compliance API family for sessions that run in the cloud, are where Cowork scheduled task activity is found. Their session list returns the cloud runs of those tasks, and each session's transcript holds the prompts, responses, and tool calls of one conversation. Access requires a Claude Enterprise organization and a Compliance Access Key with the `read:compliance_user_data` scope. Once a user deletes the task, the sessions from its runs are deleted too, and the Compliance API offers no recovery.